At an architecture studio, Chiara notices that Claude answers her email questions even though there's no way to pick a model in the pane. A friend at another firm has no picker either, and every one of his messages fails.

Both are seeing the same Claude for Outlook behavior. On Foundry direct (a direct connection to Microsoft Foundry) or an LLM gateway using `gateway_api_format: anthropic`, Outlook hides the model menu when the connection offers no model under an ID that it accepts. It then usually sends each message to `claude-opus-4-7`.

If the gateway or Foundry resource serves Claude Opus 4.7 under exactly that ID, messages work without the menu, as they do for Chiara. If it refuses that ID, the message fails, and the error in the chat pane depends on the HTTP status returned. Copy error details, next to the error, shows that status and the model ID sent.